A freelancer maintains an overnight job that copies a yoga school's Zoom class recordings to S3. One night Zoom rejects the job's credentials partway through, and trying again with the same token would change nothing. He needs the job to get a fresh token first.

The retry code in the Recording Download Pipeline guide, from the partner-built Zoom plugin in anthropics/knowledge-work-plugins, covers this case. When a download fails with HTTP 401, it runs `await refreshAccessToken()` and then rethrows the error. Rethrowing is what makes the `async-retry` package try the download again, this time after the refresh. Every other error except 404 is also rethrown and retried; a 404 is treated as permanent and stops the retries through `bail`. The guide calls `refreshAccessToken` without defining it in this example.

```javascript
} catch (error) {
  if (error.response?.status === 404) {
    bail(new Error('Recording not found'));
    return;
  }
  if (error.response?.status === 401) {
    // Refresh token and retry
    await refreshAccessToken();
  }
  throw error;  // Retry
}
```